**Questions and answers: what mail can Claude for Outlook work with?**

*How do I get Claude into Outlook?*
Claude for Outlook is an add-in that you can install yourself from its listing on Microsoft AppSource by selecting "Get it now". Afterward, open or select an email in Outlook, select the Claude button, and sign in with your Claude account. Desktop Outlook can be slow to show a new add-in, so if the button is missing, restart Outlook.

*I added my Gmail account to Outlook. Will the add-in work on it?*
No. Gmail, Yahoo, iCloud, IMAP, and POP accounts added to Outlook are unsupported. Microsoft states that add-ins are not supported on these accounts in Outlook on Windows.

*Can it sort our team's shared mailbox?*
It cannot. Shared mailboxes are not supported, and neither are mailboxes you open as a delegate. Searching, triaging, and moving mail happen only in your own mailbox.

*What does triage produce in my own mailbox?*
Claude for Outlook separates your unread inbox into what needs you, what Claude can handle, and what is noise.

*I was added late to a long thread. What can it tell me?*
Ask for a summary. Claude reports the decisions made, the items still open, and who owes what, and it provides per-email citations.

*Do I have to open attachments first?*
Not for `.docx` and `.xlsx` files. Claude for Outlook reads those attachments inline, without you opening them.